# One vault key, two products: a side-by-side comparison

Both Claude Platform and Claude Enterprise support customer-managed encryption keys (CMEK) held in Azure Key Vault. The Azure preparation is shared, but the work inside Claude differs.

| | Claude Platform | Claude Enterprise |
| --- | --- | --- |
| Where keys are managed | **Encryption keys** on the Data retention page of the Claude Console | **Encryption keys** on the **Data and privacy** page under **Organization settings** in claude.ai |
| Address | `https://platform.claude.com/data-controls/retention#encryption-keys` | `https://claude.ai/admin-settings/data-privacy-controls` |
| What the key covers | The workspace that it is attached to | The whole organization, with only one key allowed |
| Sequence | Add, verify, then attach as its own step | Add |
| When you confirm reading the CMEK documentation | After **Save** while attaching, just before **Confirm** | In the **Add key** dialog, before **Continue** |
| Success message | **Workspace settings updated.** | **Encryption key configured.**, followed by **Done** |
| Permanent step | Attaching | Adding |

A few details sit outside the table. In the Claude Console, the **Encryption keys** section may be hidden until you choose **Organization** in the top dropdown. To attach, you switch that dropdown to the workspace, select the key under **Encryption key**, and click **Save**. Teams that prefer scripts can do the adding and attaching on Claude Platform through the Admin API.

On Claude Enterprise, clicking **Add** starts a check that lasts up to 30 seconds. A failure reads **The encryption key couldn’t be added.**, and you then find the cause and retry. After a success, data written from that moment is protected by your key. Some features turn off or change for every user, so a trial belongs in a separate organization.